Pet owners text a veterinary clinic's booking line, and Claude labels each message as an appointment, a refill or something else. The developer wants the label immediately, so her system prompt currently pleads, "Do not reason, just answer."

Claude's Messages API has a request setting for this. Setting `thinking.type` to `"disabled"` or `"between_tools"` makes Claude answer with no reasoning first. The choice depends on the model: each model accepts one of the two values or neither, and many models don't allow thinking to be turned off. Once either value is set, `thinking` takes no other field, so `type` stands alone.

In the Python SDK, the argument looks like this:

```python
thinking={"type": "disabled"}       # for example, claude-haiku-5-5
thinking={"type": "between_tools"}  # claude-sonnet-5-5
```

Claude Haiku 5.5 and Claude Sonnet 5.5 take these values only at `high` effort or lower.